**0.20.0 as a direct upgrade target**

Version 0.20.0 of self-hosted Claude Managed Agents can be reached in a single upgrade from any earlier release, on Kubernetes or on Docker Compose. Every deployment running something older than 0.20.0 should upgrade. Intermediate releases don't have to be installed along the way. To learn which release is running now, read the name of the archive that the deployment was installed from, since the release number is part of it.